**I just want one total per model and workspace for March, not a day-by-day breakdown. Do I sum the buckets client-side?**

There's no need. Anthropic's Usage and Cost Analytics API (beta) returns rows, not buckets, and `time_bucket_width` has no default value. Leave it out, and each combination of your `group_by[]` values comes back as a single row covering the whole requested range:

```
GET /v1/organizations/analytics/usage?starting_at=<start>&ending_at=<end>&group_by[]=model&group_by[]=workspace_id
```

That gives one row per model and workspace pair for the month, and March's 31 days fit within one request. If you later want a breakdown over time, set `time_bucket_width` to `1m`, `1h` or `1d`. Once a bucket width is set, `ending_at` becomes mandatory.